The Messages API and Claude Managed Agents both carry the same support status for vision, the Claude Platform feature for sending images to Claude: always on. In a Messages API request, a developer supplies the picture as an `image` content block and has nothing to enable beforehand. Managed Agents sessions have image input on in the same way. Individual platforms can still restrict how the image is supplied; Amazon Bedrock, for example, takes base64 sources only.